**Q: We have some liquidity pool and staking positions. How does the TRES balance check handle those, and should I worry that my LP rows are a little off?**

A: The `tres-asset-balance-validation` skill in the TRES Finance plugin for Claude Code breaks DeFi positions into their underlying tokens. Tokens from LP (liquidity pool), staking and lending positions appear as individual rows in a dedicated purple section of each wallet card. Where TRES has position data, the TRES amount and the DeBank amount are compared. A small gap on an active LP position is normal: the skill says minor discrepancies there are expected, because TRES Finance and DeBank take their snapshots at different times. In the report's badge scheme, Minor means a delta of 1–10%.